# The Enterprise Admin Console in Claude Desktop on 3P

Claude Desktop on third-party (3P) becomes a third-party deployment through a managed configuration. The Enterprise Admin Console is the delivery model in which that configuration is never packaged for devices. An organization deploys only the app. When a user signs in with a work account, the app downloads that user's configuration.

The settings live in the console itself. Anthropic hosts it, and the organization's administrators edit it in a browser. Where people need different values, administrators use permission policies, which apply per group of users.

This model serves organizations that want one central place for settings but don't want to operate MDM (mobile device management) profiles or a server. It assumes that users can sign in to Claude Desktop with a Claude account tied to their work email. Setup begins by contacting an Anthropic representative, who has the organization provisioned.

Because Anthropic hosts the console, it stores the organization's user list and the settings that administrators save. Prompts still go only to the organization's inference provider, and conversations stay on the device.

Order matters at first launch. Administrators save a configuration in the console first, and only then do users install the app and sign in.

Later changes follow a short path. An administrator saves the change in the console, and running apps pick it up at their next check. For most settings, the app then asks the user to relaunch. By comparison, an MDM deployment requires exporting and pushing an updated profile, and a bootstrap server deployment takes effect at each device's next fetch.